An `if`/`else` covers one kind of code execution result in Go, while the other kind needs a `switch` with three arms. The extra arm handles encrypted output. In the Anthropic Go SDK, the two-way case is `BashCodeExecutionToolResultBlock`, and the three-way case is `CodeExecutionToolResultBlock`, which can be returned when another tool names code execution in `AllowedCallers` (the default for `web_search_20260209` and later).

```go
switch b := block.AsAny().(type) {
case anthropic.BashCodeExecutionToolResultBlock:
    if b.Content.Type == "bash_code_execution_result" {
        fmt.Println(b.Content.Stdout)
    } else {
        fmt.Println(b.Content.ErrorCode)
    }
case anthropic.CodeExecutionToolResultBlock:
    switch b.Content.Type {
    case "code_execution_result":
        fmt.Println(b.Content.Stdout)
    case "encrypted_code_execution_result":
        fmt.Println(b.Content.ReturnCode, b.Content.Stderr)
    default:
        fmt.Println(b.Content.ErrorCode)
    }
}
```